A team building a warehouse inventory app runs one Claude Haiku 4.5 agent that answers stock lookups and another that patches code. Both can ask a stronger model for a plan. The lookup agent does well, but the coding agent rarely asks and produces weaker fixes.

This pattern matches how Claude Haiku 4.5 behaves with the advisor tool, a beta feature in which a faster executor model consults a higher-intelligence advisor model mid-generation. Haiku 4.5 follows the default advisor guidance conservatively. For research and lookup work, the resulting low call rate is appropriate. For coding, it costs quality, because an early consult there is reliably worth its price.

The team can leave the lookup agent alone and steer the coding agent through its system prompt, using Anthropic's alternative block for Haiku executors on predominantly coding or write-task workloads.